An effort sweep is a run of your evals across effort levels, the settings that control how much a Claude model thinks, to find the one that fits. Rerun the sweep when moving to Claude Fable 5.2. The levels rank in the same order across Claude models, but the amount of thinking at a given level can differ, so a setting tuned on Claude Fable 5.1 or Claude Opus 5.5 should not be carried over.